**Sizing `max_tokens` for `high`, `xhigh` and `max` effort**

`max_tokens` needs headroom when Claude Sonnet 5 runs at `high`, `xhigh` or `max` effort, so that thinking and tool calls have room. On long tasks adaptive thinking can consume a large share of this budget. If it is tight, the response might be almost entirely thinking, followed by a truncated answer and:

```text
stop_reason: "max_tokens"
```

Either raising `max_tokens` or dropping to `medium` effort resolves the problem.